**Migration testing for adaptive thinking, step by step**

Migration testing comes before any traffic moves from extended thinking (`budget_tokens`) to adaptive thinking (`output_config.effort`) on the Claude API.

1. Run a sample of real requests with the new settings.
2. Compare answer quality, latency and thinking token usage with the earlier results. The thinking count is in `usage.output_tokens_details.thinking_tokens`.
3. Look at `stop_reason`. Where it is `max_tokens`, raise `max_tokens` or lower the effort level.

These steps apply when staying on Claude Sonnet 4.6 and when moving to a Claude 4.7 or later model.